**Requirements: a chat assistant that migrates databases (Claude Messages API, async tools, Python)**

The assistant starts from Anthropic's Python tutorial loop for async tools, on a model that supports them. A slow `migrate_database` tool gets a running result immediately and a late result when it finishes. Operators keep typing meanwhile.

**R1. Operator messages.** The tutorial sends a single user message at the start, and its results helper rebuilds the last message on the assumption that only results are in it. Operator text shall therefore be stored separately. The helper shall build every `user` message, results first and text after.

**R2. Interruption.** A new operator message shall end the waiting in both places: while a `wait` call is held unanswered, and after Claude has ended its turn.

**R3. Progress.** The code that waits for and collects results shall handle new output, since the tutorial version reacts only to finished calls. The helper shall tell a call's first running result from a progress update by some means other than `status`, which is equal in the two. When it skips an update, the output shall be kept and no request sent.

**R4. Limits.** Each migration shall have a time limit, so that no call stays open forever. The team shall choose the limit on one wait and the limit after Claude ends its turn, setting the latter above the slowest tool's duration. Shutdown shall be able to stop a migration and its child processes.

**R5. Output.** Every result, errors included, shall repeat the database name, as the tutorial's `run_tests` output opens with the package name. Migration logs can carry text from outside the team's control and shall be treated as untrusted. Any risky step, of the kind that a deploy or a payment is, shall follow Anthropic's guidance on handling async tool output safely.